Where would a portfolio manager with ten minutes before a meeting find the price target, and where the revised thinking on the stock? If the quarterly note was drafted with the earnings-analysis skill from the earnings-reviewer plugin in Anthropic's financial-services repository, its page layout tells him.

Page 1 is the earnings summary, carrying the rating, price target and key takeaways. Pages 2-3 give the detailed results analysis, and pages 4-5 cover key metrics and guidance. The updated investment thesis occupies pages 6-7. Valuation and estimates follow on pages 8-10. Pages 11-12 hold an appendix, which is optional. The manager can therefore read page 1 for the target and turn to pages 6-7 for the thesis. The repository describes such notes as drafts for review by a qualified professional, not investment advice.